**Decision guide: does the Helius plugin fit your project?**

A developer browsing the Claude plugin marketplace can check the Helius plugin against a project by asking a few questions in order. The answers below rest on what the plugin's marketplace listing says about it.

*Which blockchain is the project on?* Helius is listed as a plugin for building on the Solana blockchain with Helius. If the project targets Solana, the plugin's stated purpose matches. A project on a different chain falls outside what the listing describes, since the listing names Solana alone.

*Will the work need tools that deal with the blockchain?* Live blockchain tools are the first item the listing says the plugin provides.

*Is help with writing the code wanted?* The second item is what the listing calls "expert coding patterns," offered for Solana development.

*Does an account still have to be set up?* The third item is autonomous account signup, which the listing presents alongside the tools and the patterns as part of the same plugin.

Consider a developer starting a Solana application who wants blockchain tools, coding patterns to follow, and an account. Each of those three needs lines up with one of the plugin's three listed offerings. That developer's next step is the Helius page at claude.com/marketplace/plugins/helius, which holds the install option and a "Plugin source" item.